An operations engineer is preparing the deployment settings for a colleague's Zoom chat app and needs to know which credentials the code reads and under what names. The app follows the Rivet getting-started pattern from the Zoom plugin in Anthropic's knowledge-work-plugins repository. There, the Zoom Rivet `TeamChatClient` is constructed with five options: `clientId`, `clientSecret`, `webhooksSecretToken`, `installerOptions` and `port`. The first three come from environment variables:

```javascript
clientId: process.env.RIVET_CLIENT_ID,
clientSecret: process.env.RIVET_CLIENT_SECRET,
webhooksSecretToken: process.env.RIVET_WEBHOOK_SECRET_TOKEN,
```

So she defines `RIVET_CLIENT_ID`, `RIVET_CLIENT_SECRET` and `RIVET_WEBHOOK_SECRET_TOKEN`. The spelling differs in one place: the option is `webhooksSecretToken` with a plural "webhooks", while the variable uses the singular `WEBHOOK`.